`updated_at` on a Claude Tag Bundle credential moves every time a request sends the credential's secret, even if that request changes nothing. This is the one exception to a rule of the Claude Tag API (beta, Claude Enterprise organizations only): a request that alters nothing causes no write. The field is named `updatedAt` in the Java and PHP SDKs and `UpdatedAt` in the C# and Go SDKs.